Millions of lines of code, spread across hundreds of customer codebases, is the processing volume that an Anthropic case study attributes to one company using Claude on Google Cloud. That company is Augment Code, a small software business that builds AI-powered development tools for teams working with enterprise systems such as databases and networking platforms.